**`e.x`, `e.y` and `pixel.uv`**

`e.x` and `e.y` give the click position in a Claude Code mod's `ui.pointer` event, each from `0` to `1`, measured from the backdrop's top left. Inside the shader, `pixel.uv` uses that scale too, but its origin is the bottom left. To draw where the user clicked, pass `e.x` and `1 - e.y` through the `Shader` element's `values` prop. Shader backdrops run in the Desktop app's Code tab with Claude Code v2.1.326 or later.

```javascript
on('ui.pointer', async ($, e, next) => {
  clickX = e.x
  clickY = 1 - e.y
  $.ui.invalidate('ui.render') // the render hook passes values: { clickX, clickY }
  return next(e)
})
```